Recovering gracefully from a Skill problem, while letting unrelated failures propagate, takes one check on the error text. If the text contains `"skill"`, run your Agent Skill handling; if it doesn't, `raise` again. With the Claude API's Python SDK, the exception to inspect this way is `anthropic.BadRequestError`, caught around the Messages call:

```python
client = anthropic.Anthropic()

try:
    response = client.messages.create(
        model="claude-opus-5-6",
        max_tokens=4096,
        container={
            "skills": [{"type": "anthropic", "skill_id": "xlsx", "version": "latest"}]
        },
        messages=[{"role": "user", "content": "Build a budget spreadsheet"}],
        tools=[{"type": "code_execution_20250825", "name": "code_execution"}],
    )
except anthropic.BadRequestError as e:
    if "skill" in str(e):
        print(f"Skill error: {e}")
    else:
        raise
```